**Calling Create Federation Rule with curl**

Create Federation Rule is the Claude API endpoint that adds a rule binding an external OIDC identity to Anthropic. With curl, it takes a JSON body posted to `https://api.anthropic.com/v1/organizations/federation_rules` and three headers: `Content-Type`, `anthropic-version` and `Authorization`. Replace `<token>` with an OAuth access token that has the `org:admin` scope. An Admin API key is not accepted here.

```bash
curl https://api.anthropic.com/v1/organizations/federation_rules \
    -H 'Content-Type: application/json' \
    -H 'anthropic-version: 2026-10-21' \
    -H "Authorization: Bearer <token>" \
    -d '{
          "issuer_id": "fdis_01SDCCSbTxrXDpWc1phhtcfK",
          "match": {
            "claims": {
              "event_name": "push",
              "ref": "refs/heads/main",
              "repository_id": "123456789",
              "repository_owner_id": "987654321"
            }
          },
          "name": "prod-deploy-pipeline",
          "oauth_scope": "workspace:developer",
          "target": {
            "service_account_id": "svac_01SDCCSbTxrXDpWc1phhtcfK",
            "type": "service_account"
          },
          "workspace_id": "wrkspc_01AbCdEfGhJkLmNpQrStUvWx"
        }'
```